**Why a local token estimate runs higher than reported usage**

An application that estimates input size by adding up every entry in `messages` will include text that the Claude API does not count when the history holds spent one-turn reminders. The response's usage and the token count both follow what renders, and a reminder with a later user message after it renders nothing.

Such entries are cleared turn-scoped system messages, created with `clear_at: "next_user_message"` under the `mid-conversation-system-clear-at-2026-08-21` beta. An estimate can skip them, but the request cannot: they are part of the conversation history and are resent verbatim.